**Error information in the content-rich prompt example**

The content-rich debugging prompt example in Anthropic's guide "Scaling agentic coding across your organization" gives Claude Code errors from every layer of its sample app. It includes the full server stack trace, the database connection errors taken from the logs, and the browser console error. One line from each is shown here, in that order:

```
Error: Authentication failed during login process

[2024-01-15 14:23:15] ERROR: Query execution failed - relation "users" does not exist

POST http://localhost:3000/api/auth/login 500 (Internal Server Error)
```